**I counted my prompt's tokens against one Claude model last quarter. Can I reuse that number for a different model?**

Not safely. Count again, using token counting with the specific model you plan to call. Tokens are the smallest units that a language model processes, and the number of characters in one depends on both the Claude model and the language of the text. The gap can be large: Claude 4.7 and later models and Claude Mythos Preview have a newer tokenizer that produces approximately 30 percent more tokens for the same text than earlier models. If your old count came from an earlier model and the new target is in that newer group, the saved figure will be too low.